**Why a Viewer cannot list encryption key registrations on Google Cloud**

A caller with `roles/claude.viewer` or `roles/claude.user` on Claude Models on Google Cloud (Anthropic managed) is denied even a simple read under `/v1/organizations/external_keys`, the routes that handle the organization's encryption key registrations. The Viewer role's `get` and `list` access applies to workspace resources, and these keys are checked on the Anthropic organization. Among predefined roles, the work belongs to `roles/claude.admin`, which holds `externalKeys.create`, `externalKeys.get`, `externalKeys.list`, `externalKeys.update` and `externalKeys.delete`.